# One request, several attempts: what an application has to account for

Code written for the Claude API often treats the requested model as the model that answers. Server-side fallback, a beta feature turned on with the `fallbacks` field and the `server-side-fallback-2026-07-01` beta, breaks that assumption. After a safety classifier refusal, the same request can continue on another model. Each run on a model is called an attempt.

Consider a request whose `fallbacks` list names two models. The requested model refuses, and the first entry gets its one attempt. If that model refuses too, the second entry runs. A refusal in an excluded category would end the chain early, and the API would return it.

Billing follows the attempts. Up to three models took part in that one request, and the response reports how each attempt is billed. Prompt caches belong to a single model, so a fallback model doesn't read the first model's cache.

Delivery mode doesn't restrict the feature: a request may stream or wait for the complete response. A streaming client can print text as it comes in, flag the spot where a different model picks up, and identify the model that produced the answer. Batch processing and token counting, by contrast, don't accept `fallbacks`.

When results surprise a developer, the symptom points to what to check:

| Symptom | Something to check |
| --- | --- |
| The request didn't fall back | Whether `fallbacks` was sent, and whether a safety classifier refused |
| The response came from an unexpected model | Whether `"default"` was used, since the refusal's category then selects the model |
| An error on `fallbacks` | Whether the list has one to three entries, and whether the request is valid as a direct request to every named model |